`prefix_diff.py` handles captured Claude API traffic that uses on-demand compaction (beta `compact-2026-09-04`) by aligning a request with the earlier one on a kept thinking block present in both. When the capture contains the compaction request itself, the script adds three checks:

- that request's `system` and `tools` against the conversation's;
- the `system` and `tools` of the adopting request (the first to carry the `compaction` block) against the compaction request's;
- the dropped range against the messages the compaction request carried.